With server-side fallback, the Claude API itself handles the retry when a safety classifier declines a request: it tries another model within the same request. This is the approach to pick when the retry should happen on the API side, inside one call. It has two limits. The feature is in beta, and the models named as fallbacks must be permitted ones.